**Pull request description: describe the backend repository alongside the frontend**

*Component:* Claude Managed Agents integration, Java SDK (beta API under `client.beta()`)

**Why**

The agent's job touches both of our codebases, and until now the session parameters named only `org/frontend`. A single Managed Agents session can mount more than one GitHub repository, so this change describes both repositories for the same session.

**What changed**

Each repository is now a separate `BetaManagedAgentsGitHubRepositoryResourceParams`, the class that describes one repository to be mounted as a session resource. Each entry has its own three values: `.url(...)` identifies the repository, `.mountPath(...)` sets where it is mounted, and `.authorizationToken(...)` provides the GitHub token.

```java
import java.util.List;

var resources = List.of(
    SessionCreateParams.Resource.ofGitHubRepository(BetaManagedAgentsGitHubRepositoryResourceParams.builder()
        .url("https://github.com/org/frontend")
        .mountPath("/workspace/frontend")
        .authorizationToken("ghp_your_github_token")
        .build()),
    SessionCreateParams.Resource.ofGitHubRepository(BetaManagedAgentsGitHubRepositoryResourceParams.builder()
        .url("https://github.com/org/backend")
        .mountPath("/workspace/backend")
        .authorizationToken("ghp_your_github_token")
        .build()));
```

**Notes for reviewers**

- Both entries pass through `SessionCreateParams.Resource.ofGitHubRepository(...)`. That factory method converts the repository parameters into a session resource, which is the form used when collecting several repositories with `List.of(...)`.
- Mount paths follow the naming in Anthropic's Java examples, where a repository's directory sits under `/workspace` and takes the repository's name. `org/frontend` goes to `/workspace/frontend` and `org/backend` goes to `/workspace/backend`.
- The token is written once per entry. Both entries show the same placeholder, `ghp_your_github_token`, but `authorizationToken` is a setting on each repository.
- This change does not call `agents().create`. The session continues to reference the stored agent ID.